The head of enablement at a software consultancy wants to tell apart a Claude chat project that one enthusiast uses heavily from one that a whole team has adopted. A single activity number would hide the difference.

Get Chat Project Usage, the Claude API's beta endpoint at `GET /v1/organizations/analytics/apps/chat/projects`, reports three metrics in each row of its `data` array. `message_count` is the number of messages sent in the project. `distinct_user_count` is the number of different people who used it. `distinct_conversation_count` is the number of distinct conversations in it.

Many messages with a `distinct_user_count` of 1 point to the lone enthusiast. Her report must allow for one gap: `distinct_conversation_count` is null on aggregated rows where a distinct count cannot be computed, so null should not be charted as zero. Access requires a Claude Enterprise plan and an API key with the `read:analytics` scope.